Who marks a skill's programs as executable depends on who fetches the skill. In self-hosted Claude Managed Agents sandboxes (beta), an agent can directly run executables shipped inside its skills. Fetch the skills yourself, and setting the permissions falls to you. Leave the download to a prebuilt worker, either the `ant` CLI worker or an SDK worker, and extraction keeps the executable permissions recorded in the skill bundle.